An automated search for a cheaper Claude configuration can be misled in two ways. A change may suit only the tasks that were examined, and identical runs of one starting configuration can vary by several tasks. The remedy for the first is a held-out split, unread by the search, on which adoption is decided. For the second, repeating the baseline ahead of any change gives the adoption gate a noise bar. Both settings apply to `/claude-api hillclimb`, a command of the Claude API skill in Claude Code.